Anders analyzes sensor data. With Claude Code in Auto mode, he asks it to upload two files to a connected app: a chart in his home folder but outside the project, and a log on a drive mounted outside his home folder altogether.

File transfers with connectors (beta) let Claude send files to apps from the connectors directory, and Claude Code checks where each file lives. It asks before sending a file from outside your working folders, even in Auto mode or when the tool is set to Always allow, unless you bypass permissions. Anders therefore gets a request for the chart, and he should check the file and the app before allowing it.

The log needs a step first. To send a file from outside your home or temporary folder, add its folder with `/add-dir`, then ask Claude Code to send it.